**Q: I just learned about orchestrator-workers and I love it! Should I put it behind everything in my Claude app, even the quick one-line rewrites?**

No. In this pattern an orchestrator LLM breaks a task into subtasks and delegates them to worker LLMs, which is more machinery than some jobs need. The Claude Cookbook's Python recipe "Orchestrator workers" (December 19, 2024) advises against it for simple tasks with a single, clear output, because the added complexity isn't justified. A one-line rewrite fits that description.

The recipe also warns against it for latency-critical applications, since multiple API calls add overhead. Every request costs one orchestrator call plus one call per worker. Save the pattern for tasks that need several distinct perspectives and whose best subtasks depend on the input.